Scrolling through the model list, the developer of a wedding seating-chart planner hunts for two entries of the same Claude model, one per hosting location, and finds only one.

That is expected in Claude in Microsoft Foundry: every model appears once in the catalog, no matter how many hosting options (Hosted on Azure, Hosted on Anthropic) it supports. The choice comes later, during deployment. In the new Foundry portal, with the **New Foundry** toggle on:

1. Select **Discover** in the upper-right navigation, then **Models** in the left pane.
2. Search for the Claude model and select it.
3. On the model card, select **Deploy**, then **Custom settings**.

**Custom settings** opens the deployment settings pane. **Default settings** skips the choice: for a model available in both hosting options, the deployment is automatically configured as Hosted on Azure.